A newer model on a self-hosted Claude Managed Agents server can end up with a default effort level that belongs to an earlier model. This inheritance can happen when you add a model entry to the server's settings for a model released after the server and give no default effort in it. To prevent it, include a value for `effort_default` in the entry.